`make_confirm()` (TypeScript: `makeConfirm()`) is an example factory, written in your own code, that builds the `confirm` approval callable for the beta browser toolset in Anthropic's Python and TypeScript SDKs. Every invocation creates an empty `granted` set, so the returned callable starts with no approvals. Call the factory once for each toolset, and give each user a toolset of their own.

```python
from collections.abc import Callable
from anthropic.tools.browser import BetaConfirmContext

def make_confirm() -> Callable[[BetaConfirmContext], bool]:
    granted: set[tuple[str, str, str]] = set()  # empty on each call

    def confirm(context: BetaConfirmContext) -> bool:
        ...  # ask a person and record approvals in granted

    return confirm
```